# Local runs and CI runs of the Browser Use Demo tests compared

The test README for the Browser Use Demo, in Anthropic's claude-quickstarts repository under `browser-use-demo/tests/`, gives general commands for running its pytest suite and a separate set for continuous integration (CI). Both measure coverage of `browser_tools_api_demo`, and they differ in installation options and report format.

| Step | General instructions | CI instructions |
|---|---|---|
| Install | `pip install -r test-requirements.txt` or `pip install -e ".[test]"` | `pip install -e ".[test]"` |
| Coverage report | `--cov-report=html` | `--cov-report=xml --cov-report=term` |
| After the run | Open `htmlcov/index.html` | Generate a coverage badge |

On a developer's machine, `pytest tests/` runs all tests, and coverage is an addition to that command:

```bash
pytest tests/ --cov=browser_tools_api_demo --cov-report=html
```

The CI sequence installs with extras, asks for two report formats in one run, and ends by writing the badge to `coverage.svg`:

```bash
pip install -e ".[test]"
pytest tests/ --cov=browser_tools_api_demo --cov-report=xml --cov-report=term
coverage-badge -o coverage.svg
```

Coverage figures matter because the README sets a target for contributors: anyone adding features or refactoring is asked to maintain more than 95% code coverage. The same list asks them to add tests for new functionality, make sure all edge cases are covered, run the full test suite before committing, and update the README if the test structure changes.